Gareth runs Claude Code sessions on plain Linux VMs with no cluster and no remote login server. The network test he was given asks for a node address, a Kubernetes API address, and an SSH port, and he was about to make some up.

The test is `egress-check.sh`, the egress check script for self-hosted runners behind the self-hosted Agent Proxy (public beta). It verifies what the runner egress rule blocks, and three of its values accept `none` where they don't apply. `NODE` is `none` for a runner directly on a VM. `KUBE_API` is `none` outside Kubernetes. `LOCAL_SSH` is `none` in a pod or container, or on a VM without an SSH server.

Gareth's case matches all three:

```bash
NODE=none
KUBE_API=none
LOCAL_SSH=none
```

With `NODE=none`, the script checks the VM's kernel settings instead of node addresses.